At a small architecture firm, the office administrator wants one Claude Tag Bundle available across the whole Slack workspace and every channel in it, without naming each channel. The beta Attach Bundle endpoint of the Claude API, `POST /v1/organizations/claude_tag/bundles/{bundle_id}/targets`, takes a workspace as its target. The request body carries two fields: `type` set to `"slack_workspace"`, and `slack_workspace_id`, the workspace's identifier, a string of 8 to 64 characters that starts with `slws_`. The workspace has to be set up before the call. In the body below, the placeholder stands for her workspace's real identifier:

```json
{
  "slack_workspace_id": "slws_...",
  "type": "slack_workspace"
}
```